**Nothing wrong with the key, but the request was blocked**

A message that begins "The request to your key management service was blocked by its network access controls" directs attention to network rules, such as an IP allowlist or KMS firewall. Your customer-managed encryption key (CMEK) may be in good order. Confirm that those rules let through requests from Anthropic's published IP addresses, and allow them if they don't. Anthropic support is the contact when the configuration already seems right. The 400 error behind the message is `cmek_key_network_blocked`.